A gaming community moderator likes a browser-based research analyst but says his members will never leave their chat server to use it. He asks his developer friend what moving it there would change.

With the Chat SDK × Claude Managed Agents quickstart (anthropics/claude-quickstarts), the friend adds the Slack, Teams, Discord, Telegram or WhatsApp adapter next to the web one in `src/bot.ts`. The bridge to the Managed Agents session doesn't change. The "Brief ready" JSX card starts rendering natively on the new platform. The fenced tool-call trace, which the web page shows as a collapsible list, stays raw text there, so it has to be filtered or restyled per surface. These platforms are also webhook surfaces, which changes how the message handler dispatches turns and creates sessions; `skill.md` covers that under "Two held streams".